The inference credential in self-hosted Claude Managed Agents authenticates the model calls that your server makes to your inference provider, the place where the model runs. The server (`cma-server`) holds it. Your applications don't need it, and neither do your workers, the programs that take work from the server and run an agent's shell and file tools in your sandboxes.